A drone-survey planning agent should pause for review whenever its expert guidance was cut off. The developer needs a field to branch on, whichever stronger model is plugged in.

Claude's advisor tool (beta, `advisor_20260301`, Messages API) supplies one. When the advisor model that the executor consults reaches its cap, the result looks like this:

```json
{
  "type": "advisor_tool_result",
  "tool_use_id": "srvtoolu_abc123",
  "content": {
    "type": "advisor_redacted_result",
    "encrypted_content": "...",
    "stop_reason": "max_tokens"
  }
}
```

The plaintext `advisor_result` variant carries the identical `stop_reason`, and this holds for any advisor model. The signal shows up only if the tool definition sets `max_tokens`. On seeing it, the app can either raise the cap or let the executor, say Claude Sonnet 5.6, continue with partial guidance.